An escape-room design tool on Claude Fable 5.1 has a "start over" button, periodic compaction and a fallback model. Its developer wants to know at which of these moments a fresh prompt and tool list can be generated.

Preserved thinking on the Claude API checks each replayed `thinking` block against the conversation before it, so `system` and `tools` may be re-rendered at only three declared boundaries:

- a new conversation;
- a user-invoked reset, which covers the button;
- a request after compaction that sends no thinking blocks.

The fallback is not on the list. A model switch is no boundary: a re-render that persists into later requests on the model that minted the blocks is a break, with the switch as its trigger. A fixed prompt per model can be one too, whenever one model that runs the check reads blocks from another that runs it.